JPMorganChase was rolling out Claude across the firm as of November 9, 2026, when Anthropic published the article "JPMorganChase expands Claude Code to more employees across the firm." The rollout included Claude Code and extended to more employees beyond engineers. Among the groups Anthropic described using Claude were product teams, infrastructure and operations teams, and the firm's security team.